**Shape of `HeaderMismatchError` in MCP 2026-07-28**

`HeaderMismatchError` is a JSON-RPC error response in the Model Context Protocol (MCP), version 2026-07-28, sent when a server rejects a request over mismatched, missing or malformed HTTP headers. It has `jsonrpc` set to `"2.0"`, an optional `id` of type `RequestId`, and an `error` member that is an `Error` whose code is fixed at `-32020`.

```typescript
interface HeaderMismatchError {
  jsonrpc: "2.0";
  id?: RequestId;
  error: Error & { code: -32020 };
}
```